An IT administrator at an architecture practice has been listing her organization's Claude spending caps and working out by hand which ones are in effect. The Anthropic TypeScript SDK provides a dedicated beta method for effective spend limits, nested under the `spendLimits` resource as `effective`.

She calls `client.beta.organization.spendLimits.effective.list({ ...params })`. The SDK sends GET /v1/organizations/spend_limits/effective and returns a `BetaSpendSummariesPageCursor`, a paged list of spend summaries. `list` is the only method on `effective`.

```typescript
// client: Anthropic TypeScript SDK client; params: request parameters
const effective = await client.beta.organization.spendLimits.effective.list({ ...params });
```

Her existing code needs a type change when she switches. The call she used before, `client.beta.organization.spendLimits.list({ ...params })`, goes to GET /v1/organizations/spend_limits and returns `BetaSpendLimitsPageCursor`, which is a different type from the spend summaries that `effective.list` returns.